**Batch creation refused with a 403 and no error code**

If the call that creates a batch on the Claude API fails with 403 `permission_error` and no error code, one explanation is a restriction on your organization. Under Claude Platform linked billing (beta), Anthropic can limit an organization to billing customers, which stops it from paying for its own requests. The refusal comes at batch creation, because an organization under that limit can't use Message Batches.